Kwame maintains a TypeScript agent built on Claude and has just reworked its compiler settings and reorganized its imports. He wonders whether a review tool would notice mistakes in those language-specific places or only generic ones.

`agent-sdk-verifier-ts`, an agent in the Agent SDK Development Plugin, verifies TypeScript Agent SDK applications for correct setup and best practices, and both of his changes fall within its checks. It examines the TypeScript configuration in `tsconfig.json` as well as type safety and imports. Beyond those, it checks the SDK installation and version, correct SDK usage and patterns, agent initialization and configuration, environment and security (`.env`, API keys), error handling and functionality, and documentation completeness. That makes eight areas in all. Kwame triggers it with a plain request:

```
"Verify my TypeScript Agent SDK application"
```